**Offline access is on, yet the request is rejected**

A minute after turning on **Offline access** for a Linked billing app (beta) in the Claude Console, a back end sends a pushed authorization request for `billing:attribution offline_access` and is refused. The settings may be fine. Scope changes can take a few minutes to reach `auth.claude.com`, which refuses requests sent before the change arrives, so waiting and resending resolves it. A request for a scope that the app truly lacks is refused with the same error, `invalid_scope`.